**Q: New to Zoom development here. I want people to type a slash command in chat, get a reply, and click things in it. Which of the two chat APIs is meant for that?**

That is a job for the Zoom Chatbot API, which sends messages as your bot. The `build-zoom-team-chat-app` skill in the Zoom plugin for Claude recommends it for four use cases: building an interactive chatbot, responding to slash commands, creating messages with buttons or forms, and handling user interactions. Your plan touches all four. The alternative, the Team Chat API, is what the skill recommends for script or CI/CD notifications and for automating messages as a user, and the two types are not interchangeable.